**CreateDeployment beyond agent, environment and schedule**

CreateDeployment creates a deployment, which fires Claude Managed Agents sessions on a schedule (beta header `managed-agents-2026-04-01`). It supports optional session config the same way CreateSession does, including `resources`, `vault_ids` and `budget`. The body can also hold a `name` and an `async_tools` object such as `{"type": "enabled"}`.

```json
{
  "name": "Weekly repo review",
  "agent": "agent_abc123",
  "environment_id": "env_abc123",
  "async_tools": { "type": "enabled" },
  "vault_ids": ["vlt_abc123"],
  "initial_events": [
    { "type": "user.message", "content": [{ "type": "text", "text": "Review recent changes." }] }
  ],
  "schedule": { "type": "cron", "expression": "0 20 * * 5", "timezone": "America/New_York" }
}
```